To find out which papers sit behind a particular disagreement on Claude's inline literature map, click the tension line that represents it. Claude opens the detail below the map, and the map itself stays visible, so the overall debate and the close-up can be read together. The same click works on any other element of the map for going deeper.